**AWS KMS route in `customer-key-setup.md`**

The AWS KMS instructions for an Enterprise Frontier Safeguards (EFS) customer on Claude Platform follow Anthropic's AWS customer-managed encryption key (CMEK) guide with two changes. The key isn't limited to specific workspaces, and the key policy's `StringEquals` block is replaced with this one:

```json
"StringEquals": {
  "kms:EncryptionContext:anthropic:org_uuid": ["<ORGANIZATION_UUID>"],
  "kms:EncryptionContext:anthropic:user_profile_id": ["<USER_PROFILE_ID>"]
}
```

The platform fills in both placeholders before sending the file, using its organization UUID and the customer's user profile ID. When the key is ready, the customer sends back its ARN.